Every Sunday night a dental hygienist opens several banking apps, copies balances onto a notepad and does the sums by hand. She would like to simply ask a question and get the answer, but she does not want any assistant able to touch her savings.

Personal Finance in Claude, which Anthropic introduced in beta on November 5, 2026, addresses both wishes. She can securely connect her bank and card accounts and then ask Claude about her money in her own words, such as "Am I spending more than I make?" Access is read-only, meaning Claude can view the account information without acting on it. Personal Finance can't move, manage, or invest her money, so transfers and payments stay in her hands.